`Type`, when it is a required field with one possible value, should be deleted from request struct literals in v2 of the Claude API Go SDK (API version `2026-10-21`). Left out, it marshals as that one value.

```go
// v1
anthropic.BetaManagedAgentsTextBlockParam{
	Type: anthropic.BetaManagedAgentsTextBlockTypeText,
	Text: "Hello Claude!",
}

// v2
anthropic.BetaManagedAgentsTextBlockParam{
	Text: "Hello Claude!",
}
```

When the field arrives in a response, compare it with the string value.